Buried in a sailing route advisor is a helper function that removes all of Claude's earlier reasoning from the transcript whenever the skipper's chat moves from Claude Fable 5.1 to Claude Opus 5.5. Its author feared that foreign reasoning would break the call.

The function should go. On the Claude API, a mid-conversation switch means changing the model ID and sending the same whole conversation, thinking blocks included. A separate history for each model is also the wrong design.

Preserved thinking, the feature that determines which returned thinking blocks a model can use, handles the mismatch. A block that the new model can't use never triggers an error. Claude Opus 5.5 can't read Claude Fable 5.1's blocks, so the API drops them for that one request, doesn't bill them, and the reply comes without that reasoning. The blocks stay in the app's history.